An orchestra's librarian finds that a newsletter agent, written by a colleague, has been reading the parts-rental tools. Its token was properly signed and addressed to the right MCP gateway, and the gateway asked for nothing more.

On self-hosted Claude Managed Agents, the server signs a short-lived token that names the agent, and the author of any agent can ask for one for a receiver's audience. A valid token with the right `aud` therefore doesn't show that this agent belongs there.

The gateway needs per-agent access rules based on the `agent_id` claim, which is the agent's ID in the API. The developer adds a rule allowing the library agent's ID and none for the newsletter agent. The library agent also hands some lookups to a subagent, and subagents need rules for their own IDs, so that ID gets a rule as well.